Two product teams at a game studio ask Darius, the site reliability engineer, which telemetry exports apply to their Claude API workspaces. His current method is to download every destination in the organization and sort through the list by hand.

The server can do the filtering. List Telemetry Destinations, the beta organization endpoint `GET /v1/organizations/telemetry_destinations`, takes an optional `workspace_ids[]` query parameter with workspace IDs of the form `wrkspc_...`. It returns only the destinations that cover at least one of those workspaces, so a destination need not cover both teams to appear.

```bash
curl -G https://api.anthropic.com/v1/organizations/telemetry_destinations \
    -d "workspace_ids[]=$TEAM_A_WORKSPACE_ID" \
    -d "workspace_ids[]=$TEAM_B_WORKSPACE_ID" \
    -H 'anthropic-version: 2026-10-21' \
    -H "Authorization: Bearer $ANTHROPIC_API_KEY"
```

One request can carry at most 100 IDs. An ID that doesn't belong to one of the organization's workspaces matches nothing.